**Worked example: an email agent in the Claude Agent SDK**

Anthropic's September 29, 2025 article on the Claude Agent SDK sketches how an email agent might be built. The design follows the loop in which, Anthropic says, Claude often operates in Claude Code: gather context -> take action -> verify work -> repeat. Anthropic treats that loop as a guide to which capabilities an agent should have. This walkthrough covers the first two stages.

**Gathering context from files.** An agent must be able to fetch and update its own context. The email agent might keep previous conversations in a folder called 'Conversations' and search it when asked about them. This is agentic search, in which Claude chooses how to load large files with bash scripts like `grep` and `tail`, so the folder layout itself serves as context engineering.

**Gathering context in parallel.** The agent might also have a 'search subagent' capability. It could spin off several search subagents at once, each running a different query against the email history and returning only relevant excerpts instead of full threads. Both main benefits of subagents, which the SDK supports by default, appear here: parallel work and isolated context windows.

**Acting through tools.** The developer might define `fetchInbox` or `searchEmails` as the agent's primary, most frequent actions. Anthropic explains that tools are prominent in Claude's context window, which makes them the primary actions Claude considers, so they should be designed for context efficiency.

**Acting through bash.** Important information might be stored in attachments. With bash as a general-purpose tool, Claude could write code to download the PDF, convert it to text and search across it.